A verifier of the Access Transparency log (beta) often keeps a checkpoint signing key locally, either saved from a past call to the Compliance API's `GET /v1/compliance/transparency_log/keys` or pinned by its tooling. Confirming that key calls for a reference the serving path has no way to change. Anthropic supplies one outside the API: its documentation carries a fingerprint for each key used to sign checkpoints, the log's signed commitments to its entries. That list is titled "Published key fingerprints".